Draup for Sales has five typical uses, according to Draup's listing in the Claude marketplace. Sellers use it to prepare for a meeting in minutes, to find the right decision makers, and to spot why-now triggers, which are reasons to approach an account at this moment. They also use it to map incumbents before a displacement play, an attempt to replace a vendor already in place, and to prioritize a territory.